The `github_repository` resource benefits from caching in Claude Managed Agents (beta). After a repository has been mounted into a session sandbox, it is cached, and future sessions that use the same repository start faster. The speedup is tied to reusing a repository: it applies to the sessions that come later and mount the one already cached.